**HTTP 200 on `user.tool_confirmation` (Claude Managed Agents)**

The HTTP 200 returned for a `user.tool_confirmation` is no evidence that the custom tool call is still open. If an interrupt closed the call while it was being approved, the confirmation gets 200 all the same. The difference shows on the event stream: the server echoes your `allow` for an open call and sends no echo for a closed one. A client that real users depend on treats that echo, not the status code, as its cue to run the tool.